SandboxAQ is one of the plugins listed in the Claude marketplace. Its listing is at claude.com/marketplace/plugins/sandboxaq, and the tagline shown under the plugin's name reads "Large Quantitative Models for scientific discovery". An "Add to Claude" link on that page lets a user add the plugin to Claude. The listing also uses the abbreviation LQMs for Large Quantitative Models, the models that the tagline refers to.